**We moved everything from `always_ask` to `auto` in Claude Managed Agents. Can I delete our approval code now?**

Keep it. The `auto` permission policy has the server evaluate each tool call, and besides running or denying a call it can pause one, which happens when the server reaches no determination. The session then pauses exactly as it does under `always_ask`, and it needs the same reply from your client: a `user.tool_confirmation` event that references the triggering event's `sevt_...` ID.

```json
{ "type": "user.tool_confirmation", "tool_use_id": "sevt_abc123", "result": "allow" }
```

Send `"result": "deny"` to reject the call. Your existing handler already covers this case, and without it a paused call would have no one to answer it.